**A colleague told me Delivery Hero wanted Claude in the hands of about half its engineers. Does that match what the company said?**

Yes. The Claude customer story on Delivery Hero gave the goal as deploying Claude to approximately 50% of the company's engineers, who numbered over 4,000. That figure was a target. The story stated it together with the plan of Rodrigue Schäfer, Vice President of Platform, to build a dedicated team supplying a Claude-based tool stack tailored to Delivery Hero's internal infrastructure. For comparison, only about 15% of Delivery Hero's engineers were using Herogen, its autonomous software delivery agent, when the story was written.